Field technicians use a repair assistant over weak rural connections, so its developer wants each request to carry fewer old messages. Is it acceptable to stop sending history that has already been summarized?

With threshold compaction (Messages API, beta header `compact-2026-01-12`), the summary arrives as a `compaction` block. When the API receives that block, it ignores every content block before it. Two approaches follow: keep the original messages and let the API remove the compacted content, or drop them manually and send only the `compaction` block onward.

Dropping suits this app, with two cautions. With async tools, a tool call can still be running at the `compaction` block, so keeping the originals is the only option that is always safe. And if the block's `content` is `null`, nothing was compacted and the original messages must stay.